An internal MCP server whose hostname resolves to an address that the gateway's `allowed_ips` list does not cover fails the upstream IP check in MCP Tunnels (private beta). Running a lookup such as `dig +short docs-mcp.internal` reveals the resolved address. Only when that IP is legitimate should its CIDR range be added to the list in the gateway config. In MCP Gateway logs, this situation shows up as the message "IP validation failed".